Tidying the code of a ferry timetable service, a developer notices that the same list describing Claude's file-editing ability appears in three API calls. It looks like duplication, and the plan is to keep it in the first call only.

Anthropic's multi-turn example for the text editor tool passes the definition on every request. The opening `client.messages.create` call includes it, and so does each follow-up that returns a `tool_result` (the outcome of a view or an edit). In the Python SDK, a shared variable removes the repetition while following that pattern:

```python
import anthropic

client = anthropic.Anthropic()
tools = [{"type": "text_editor_20250728", "name": "str_replace_based_edit_tool"}]

def send(messages):
    return client.messages.create(
        model="claude-opus-5-6",
        max_tokens=1024,
        tools=tools,
        messages=messages,
    )
```

The type `text_editor_20250728` applies to Claude 4 and later models.